Stuck requests to a print-queue server end after roughly sixty seconds at a 3D printing shop, and the developer can't find that number anywhere in her own code. She suspects the worker process that runs her agent's tools.

She is looking in the wrong place. Her setup is a TypeScript self-hosted worker for Claude Managed Agents (beta), wrapping the print queue's MCP server, with no timeout set on the MCP client. In TypeScript, the backstop that turns a hung call into an error tool result belongs to the MCP SDK: it is that SDK's default request timeout, about a minute. The worker's tool call limit, which fires after 325 seconds, is the backstop for the Python and Go SDKs instead. If a minute is too long for a print operator to wait, she sets a timeout on the MCP client herself.